The `ui-toolkit/web` skill, part of the partner-built Zoom plugin in the anthropics/knowledge-work-plugins repository, lists nine features for the Zoom Video SDK UI Toolkit, a prebuilt video UI library for the web. `video` enables the video layout and sending or receiving video, and `audio` shows the audio button and carries audio. `share` is screen sharing, `chat` is in-session messaging and `users` is the participant list. `settings` covers device selection and virtual background, while `preview` gives a pre-join camera and mic preview. `recording` is cloud recording and needs a paid plan. `leave` adds the button that leaves or ends the session.